To set up Enterprise Frontier Safeguards (EFS) on Amazon Bedrock, where it is in beta, follow the setup guide that AWS publishes: https://docs.aws.amazon.com/bedrock/latest/userguide/anthropic-efs-enterprise-data-controls.html. The same AWS guide is the one to use for three further topics on Bedrock, namely storage, keys, and Safety Cases. Anthropic's other EFS pages describe the Claude Console, which is why they are not the reference for those topics here.